A client messages her advisor on his personal phone to ask about moving money between funds, and he is about to reply there because it is quick. His firm's archive does not capture that phone.

The SEC compliance checklist in Anthropic's Claude for Financial Advisors plugin, a snapshot of the rules as of July 2026, calls this an off-channel communication: business conducted by personal text, WhatsApp or personal email that the firm's archive doesn't capture. The checklist describes such messages as a major SEC enforcement focus and cites a multi-billion-dollar sweep across broker-dealers and registered investment advisers.

Its instruction is that all business communications must occur on approved, archived channels. The advisor answers the client's question through a channel that his firm has approved and archives.